A change approver at a university signs off on updates and rule changes that other staff propose. She doubts that a plain chat reply suits that kind of review and asks whether she would get something interactive to work in.

The official Automox MCP server, a Claude Desktop Extension that connects Claude to an Automox environment, includes such interfaces. Besides its tools and prompts, it exposes 14 MCP resources. According to the Claude marketplace listing, these include interactive MCP App UIs for five tasks: compliance triage, patch-approval review, policy blast-radius review, remediation-apply review and RBAC access certification. The patch-approval review and policy blast-radius review UIs are the ones closest to her sign-off work. The five UIs are counted among the 14 resources, separately from the server's 133 MCP tools.